Juggling one secret per subsidiary has become tiresome for the developer of a group-membership viewer at a hospitality-software holding company. Every subsidiary is an organization under the same parent organization, and he would like a single admin credential that spans them all.

Such a key is possible when two conditions hold: the parent organization is enrolled in Centralized Management, and it includes a Claude Enterprise organization. If either is unmet, a key in each organization remains the approach. When both are met, the place to go is admin.claude.com, since a key created in claude.ai is for one organization only. The API keys page at https://admin.claude.com/api-keys, under **Identity and access**, is where these keys are created and also where they are deleted. The role required depends on the scopes: parent organization owner for Compliance API scopes, and parent organization owner or admin for group scopes only.